"Ask for every piece in one prompt" is a prompting practice from Claude Academy's on-brand content workflow for Claude Cowork. You list all the campaign's assets in a single request, for example a blog post, landing page copy, a three-email sequence and ad copy in three lengths. Each piece then pulls from the same brief, and the message stays consistent across the set.